The agent's tool list is the place to look when an eval score depends on a tool that a Claude agent should call. Before round 1 of `/claude-api hillclimb` (iterating on a Claude-powered app against a fixed eval), confirm that the tool actually appears in that list. The same caution applies afterward. If results come back as though the tool does nothing, examine the wiring first and hold off on concluding "the model can't do this."